The last cacheable block is not always the one a developer has in mind. A top-level `cache_control` on a Claude API request selects that block automatically, so choosing a particular block requires writing the property on the block itself. In TypeScript, the field comes off the top level of `client.messages.create` and goes inside the chosen content block. This finer-grained approach to prompt caching is manual cache control.

```typescript
const response = await client.messages.create({
  model: "claude-opus-5-6",
  max_tokens: 16000,
  system: [
    { type: "text", text: "You know this rulebook...", cache_control: { type: "ephemeral" } },
  ],
  messages: [{ role: "user", content: "How does scoring work?" }],
});
```